# Design note: one certificate per hostname for a replicated Claude apps gateway

**Context.** We run several replicas of the Claude apps gateway, the container that our developers sign in to from Claude Code with `/login`. All replicas sit behind one address. Claude Code pins the fingerprint of the certificate that a developer accepts at its trust prompt.

**Decision.** TLS terminates once at the ingress, and the replicas speak plain HTTP internally. A stable certificate at the ingress is the requirement.

**What this prevents.** Letting certificates vary behind the hostname can surface in three ways:

1. The trust prompt keeps coming back. That symptom means the certificate is rotating per replica or per request.
2. Sign-in halts with `The gateway's TLS certificate changed during sign-in: it no longer matches the one you trusted`, because a sign-in request reached a server whose certificate differs from the one accepted at the start of `/login`.
3. The browser sign-in finishes, yet the session ends with `Cloud gateway sign-in was not completed` and a TLS certificate mismatch. The first request after sign-in saw a certificate that failed the pin, and Claude Code kept no gateway credential.

**Remaining risks.** Anything on the network path that intercepts TLS can also cause failures 2 and 3. A certificate rotation while someone is partway through sign-in can cause failure 2.

**Recovery.** After either failure, we first confirm that the hostname serves one certificate. For failure 2, the developer begins the sign-in again and reviews the new certificate at the trust prompt. For failure 3, the developer reruns `/login`; if our certificate isn't the pinned one, Claude Code shows the trust prompt again and warns that the certificate changed.